# Two ways the MCP Inspector reaches a server

The MCP Inspector (`mcp-inspector`) connects to Model Context Protocol servers either by starting them or by calling them over the network. The launch flags differ for each case.

**Local processes (stdio).** A stdio server is a process that the Inspector spawns itself, and everything positional on the command line becomes that process's command. Options intended for the server go after a `--` separator:

```bash
mcp-inspector node build/index.js -- --verbose --config /etc/myserver.conf
```

Leave the separator out and the Inspector parses `--verbose` as its own option, so the server never sees it. The spawned process also needs an environment. Each `-e` flag sets one variable, and `--cwd` sets the working directory:

```bash
mcp-inspector -e API_KEY=abc123 -e REGION=us-east-1 --cwd ~/projects/my-server \
  node build/index.js
```

**Remote endpoints (HTTP and SSE).** Here the Inspector takes an address, a transport and, when needed, a request header:

```bash
mcp-inspector --server-url https://api.example.com/mcp --transport http \
  --header "X-Tenant: acme"
```

The `--transport` flag accepts `http`, meaning Streamable HTTP, and `sse`. A protected endpoint requires no preparation. When the server replies `401`, the Inspector runs the OAuth flow and then retries the connection.

An HTTP server involves one more choice, the protocol era. The Inspector starts in `legacy`. Exercising the 2026-07-28 behavior means selecting `modern` or `auto`, either in Server Settings or through `protocolEra` in the catalog file, which is the Inspector's writable server list. For an ad-hoc target, the era is passed at launch with `--protocol-era legacy|auto|modern`.